ffmpeg is the tool that the Zoom plugin's Video SDK Linux guide uses to convert raw YUV video, captured with the Zoom Video SDK for Linux, into an MP4 file. The command reads `video.yuv` as raw yuv420p frames at 640x360 and a frame rate of 30, encodes them with libx264 and writes `output.mp4`:

```bash
ffmpeg -f rawvideo -pixel_format yuv420p -video_size 640x360 -framerate 30 -i video.yuv -c:v libx264 output.mp4
```